Noor is building a quick internal tool that needs three facts about a company: its name, the year it was founded and its headquarters. She would prefer not to add another library to the project just to describe three fields.

Structured outputs in the Claude Agent SDK accept a JSON Schema written as a plain object. In TypeScript, Noor's schema can be:

```typescript
const schema = {
  type: "object",
  properties: {
    company_name: { type: "string" },
    founded_year: { type: "number" },
    headquarters: { type: "string" }
  },
  required: ["company_name"]
};
```

`properties` lists each field with its type, so `founded_year` is a number and the other two are strings. `required` names only `company_name`. She passes the object to `query()` as `outputFormat: { type: "json_schema", schema: schema }` inside `options`. In Python the same schema is an ordinary dictionary given to `output_format`. Zod and Pydantic remain available if she later wants strongly typed objects.